**`changes.json` and the two steps it adds**

`changes.json` makes a PDF form-filling Agent Skill verifiable. It is an intermediate plan file that gets validated before any change is applied to the form. Introducing it adds two steps, creating the plan file and validating it, after analysis and ahead of execution:

1. Analyze
2. Create plan file
3. Validate plan
4. Execute
5. Verify

Steps 2 and 3 are the additions, and a script performs the validation in step 3.